**Q: What is MCP 2026-07-28? I saw that date string attached to the Model Context Protocol and couldn't tell what it meant.**

MCP 2026-07-28 is the fifth spec release of the Model Context Protocol (MCP), the protocol for connecting AI agents to applications. Anthropic announced on July 28, 2026 that the release was live that day. It made three main changes: it moved MCP to a stateless core, hardened authorization, and graduated official extensions. At the time of the announcement, Anthropic said that support for the new spec was being rolled out across Claude products, so the spec going live and Claude's support for it were separate steps, with the rollout still under way.